**The `Agent` tool and its `Task` alias**

`Agent` is a built-in Claude Code tool in the TypeScript Agent SDK. It launches a new agent that handles complex, multi-step tasks autonomously. The tool was previously named `Task`, and that older name still works as an alias as long as the tool is available to the session. One place keeps the old name on purpose: the `tools` array in the `SDKSystemMessage` init message lists the tool as `Task`, for backward compatibility, rather than as `Agent`.